Priya, a junior equity analyst, is covering a software company that spends heavily on salespeople and advertising. She wants to know whether rising selling costs come from hiring more people, paying them more, or buying more campaigns.

The Sales & Marketing (S&M) expense template in Task 2 (Financial Modeling) of the initiating-coverage skill separates those drivers. The skill belongs to the equity-research plugin in Anthropic's financial-services repository on GitHub. The template has these rows:

```
S&M Headcount
S&M Comp per head
S&M Personnel Costs
Marketing Spend
S&M Other Costs
Total S&M
% of Revenue
```

Headcount and compensation per head sit above personnel costs, so Priya can see staffing and pay apart from marketing spend and other costs. The last row expresses Total S&M as a percentage of revenue, which lets her compare selling intensity from one year to the next.